**Choosing the right MCP resource notification**

Two different questions about resources have two different answers in the Model Context Protocol (MCP) 2026-07-28 specification. If a client cares whether one specific resource, such as a source file, has changed and needs re-reading, it uses `resourceSubscriptions` in its `subscriptions/listen` request, and the matching notification is `notifications/resources/updated`. If it cares whether the overall list of readable resources has changed, it asks via `resourcesListChanged`, and the message on the `subscriptions/listen` stream is `notifications/resources/list_changed`. Each notification is delivered only after its own opt-in.